The exact-messages rule of on-demand compaction (Claude API, beta `compact-2026-09-04`) says that a compaction request reuses a previously sent request's `messages` without change. Two requirements lie behind it. First, the kept turns, meaning those that remain after the summary, have to come directly after the summarized messages. Second, the first kept message cannot be one that the API would merge into the last summarized message. Merging applies when the two share a role, or when the kept one is a `role: "system"` message.